**Changing scopes without unlinking the customer**

An already linked customer who goes through Claude's approval page a second time, with a different set of scopes, does not end up unlinked. The earlier connection ends and a fresh one takes its place, so the customer's organization remains linked to the app. No email goes out for this swap. That is how connection replacement works in Linked billing, a beta part of Claude Platform OAuth in which the customer's organization pays for the app's Claude API usage.